**Reading the verb: activity type suffixes that need a second look**

Activity types in the Claude Compliance API's feed (`GET /v1/compliance/activities`) usually end in a verb, and some of those verbs carry a more specific meaning than they suggest.

**created.** `platform_plugin_directory_submission_created` records a request to list a plugin in the public plugin directory, made on the API platform. `platform_spend_limit_created` refers to a fixed-dollar limit at the organization level. `platform_signing_key_created` means that a new request-signing key was registered for the org, and `platform_telemetry_destination_created` means that a telemetry destination was registered.

**updated.** `platform_spend_limit_updated` is broader than a new amount, since snoozing the limit and removing the snooze also produce it. `platform_spend_limit_alert_emails_updated` covers role targets as well as alert email addresses. `platform_plugin_directory_submission_updated` is an edit to the listing request.

**rotated.** `platform_signing_key_rotated` applies to an in-memory signing key.

**auto_disabled.** `platform_telemetry_destination_auto_disabled` follows failed deliveries, which caused the destination to be disabled automatically. It does not recover by itself: the destination receives no telemetry until an administrator turns it back on.

**deleted.** `platform_signing_key_deleted` is a permanent deletion. `platform_spend_limit_deleted` removes an org-level limit, `platform_telemetry_destination_deleted` removes a destination, and `platform_plugin_directory_submission_deleted` removes a submission.

**purchased.** `platform_prepaid_credits_purchased` records prepaid credits bought for the organization.

Any of these names can be passed in `activity_types[]` to narrow the feed, as long as the same request does not also use `exclude_activity_types[]`.